**Q: I assumed Cyera just taught its business people to use Claude Code like the engineers did. Isn't that how it got company-wide adoption?**

No, that approach was tried first and mostly stalled. Before Cyera adopted Claude Cowork, Claude Code had spread across most of its R&D organization, and the engineers behind that adoption began teaching go-to-market leaders to install it. Anthropic's case study on Cyera says a few took to it, but most stalled at the command line. Joe Tustin, Cyera's Principal Technologist for Applied AI, spent a lot of time teaching non-technical colleagues to get into the terminal. He said they learned to navigate their file directories, "but they were uncomfortable to run commands and connect to Snowflake through an API." Cyera then rolled out Cowork to the whole company.